A timeline of every restriction or ban Anthropic has placed on a Claude Platform user profile has to come from your own storage. Once one of these enforcement actions ends, it no longer appears on the profile's list of actions, so reading the profile later won't show it there. Save the entries while they are open, taking them from `enforcement_actions`.